**Did I lose my work when the Claude Science app closed?**

*Slightly panicking here! I had months of work saved in the Claude Science desktop app. I figured it would all just show up in Claude after the shutdown, but I don't see it. Is it gone?*

Your saved work won't be deleted because the Claude Science desktop app closed. You don't see it in Claude because it doesn't move automatically: you have to add it to Claude, which you do at claude.ai/move-claude-science.

The end of access to the app (December 16, 2026 for Pro, Max, Ultra and Team plans, January 8, 2027 for Enterprise plans) didn't trigger a transfer, and waiting won't bring the work over.